**Porting a small service from Anthropic's client SDK to plain HTTP requests. Anything the SDK was quietly adding that I now have to send myself?**

The API version, for one. Every request to the Claude API must include an `anthropic-version` request header, and the client SDK has been setting it on your behalf. Once you build the HTTP requests yourself, adding that header becomes your job. Its value is a date that identifies a version of the API:

```
anthropic-version: 2026-10-21
```

Put it in whatever shared code builds your requests, so that no call goes out without it. Any part of the service that stays on the client SDK needs no such change, since the SDK keeps supplying the header.